**Setting a backdrop in `session.start`**

The `session.start` hook is where a Claude Code mod sets its backdrop for the Desktop app's Code tab, because neither reloading the mod nor `--resume` keeps one. In the JavaScript below, `scene` is a name the author picks for a backdrop that the mod's own hook draws. This form of the call requires Claude Code v2.1.323 or later.

```javascript
on('session.start', async ($, e, next) => {
  await $.theme.set({ backdrop: { scene: 'night-sky' }, overrideColorScheme: 'dark' })
  return next(e)
})
```